A `chat.postMessage` failure with `not_in_channel` means the bot of the Slack × Claude Managed Agents bridge (anthropics/claude-quickstarts) was never invited, and `/invite @your-bot` in the channel fixes it. Getting mentions delivered in the first place depends on order: start the server with `bun run dev`, and only then give Slack the Request URL `<url>/slack/events`. The bot event `app_mention` is added next, with `message.im` and App Home → Messages Tab for DMs, and the changes are saved. The Request URL and bot events are set on the Slack app's Event Subscriptions page.